**Claude Ship page: the first-repository dialog**

The Claude Ship page (**Organization settings > Claude Ship** on claude.ai) opens a dialog when a repository is added and none is listed yet. The dialog asks what Claude does on the added repositories, and **Code review**, which is billed, is selected by default. Selecting **Steward** turns on PR Steward, the feature that pushes Claude's fixes to pull requests, for the organization and those repositories before a spend limit has been set. Clicking **Not now** keeps the repository listed.